Somewhere in the large codebase of a hotel-concierge agent, earlier turns are being altered, and on Claude Fable 5.2 that costs the agent its reasoning. Nobody on the team knows where it happens.

The cause is preserved thinking, the Claude API check that replayed `thinking` blocks match the conversation that produced them. For a harness that already exists, the workflow to run is:

```
/claude-api preserved-thinking-migration
```

It scans for the edits that this particular harness makes, proves them with the API's own response, fixes them one at a time, and re-measures in the same way. The team ends up with two deliverables, a break profile and the changes. The `migrate` subcommand has a different job: it explains the check and lists the append-only form of each edit. A teammate new to the check reads that explanation first, then uses the workflow to scan, measure, fix and re-measure.